Hana, a graduate student in public policy, asks Claude for recent reports on urban housing and gets an answer with several links. One of them fails to open when she clicks it, and she wonders whether her account is broken. The links come from web search, the feature in the Claude apps that lets supported models such as Opus 4.7 search the internet and respond with direct citations and source links. A known limitation of web search is that website links may occasionally not function. Hana can check the claim against the other cited sources in the response. She can also write, "Search the web for other sources on this point," since Claude can gather information from various sources. For anything critical to her thesis, she confirms it with an authoritative source.